A music-streaming app's assistant connects to a remote server offering dozens of tools, and the developer wants Claude to use only the track search. She was about to build a proxy server to hide the rest.

The MCP connector (beta `mcp-client-2025-11-20`), which lets Claude call tools on a remote MCP server from the Claude Messages API, handles this in the `mcp_toolset` entry that references the server. That entry accepts two optional fields. `default_config` holds defaults for all tools, and `{"enabled": false}` there gives allowlist mode. `configs` holds per-tool overrides keyed by tool name. Turning everything off by default and overriding one tool looks like this:

```json
{
  "type": "mcp_toolset",
  "mcp_server_name": "music",
  "default_config": {"enabled": false},
  "configs": {"search_tracks": {"enabled": true}}
}
```

The name `music` must match a `name` in the request's `mcp_servers` array.